**Spring AI MCP Server Boot Starter in the Java quickstart**

The Spring AI MCP Server Boot Starter, together with Spring AI MCP auto-configuration, is the foundation of the Java quickstart for building a Model Context Protocol (MCP) server. The quickstart is a demo of that Spring-based approach, using a weather server as its example. It does not teach how to assemble synchronous (sync) or asynchronous (async) MCP servers by hand. For manual construction of either kind, the reference is the MCP Java SDK server documentation at https://java.sdk.modelcontextprotocol.io/.